Most of the changes landing in Priya's repository now come from coding agents, and her three reviewers can't keep pace with the queue on GitHub. She wants to know whether the work that follows an opened pull request can be automated.

Anthropic's Claude Ship, in beta, helps automate pull requests on GitHub. Three agents share the job: Code Review, PR Steward and Claude Approvals. Between them they can review pull requests, work on fixes, and approve the ones that the team's policy allows. It makes no difference whether a person or a coding agent wrote the code, so Priya's agent-written changes are covered along with her engineers' own.

One limit matters for how she plans her reviewers' time. Claude Ship uses AI, and it may miss bugs, security vulnerabilities or other issues.